**Is the bar for a control fixed?**

*Compliance API, Security posture endpoint. Same settings in, same result out, forever?*

No. The values that Anthropic recommends for security controls can change, and when Anthropic changes one, your organization's result can change although nobody in the organization edited a setting. `GET /v1/compliance/organizations/{organization_id}/security_posture` evaluates every control at the time of each call, so two responses for an untouched configuration can disagree.

If you write tests or reports around this endpoint, don't hard-code the assumption that results depend on your settings alone. When a control's `status` or `rating` moves, count a changed recommendation among the possible causes, along with an end date that has come. The endpoint stores no results, so tracing the difference requires an earlier response that you saved.